Direct control over requests, retries and idempotency matters when a Zoom integration's main requirement is deterministic automation, configuration, reporting, scheduled jobs, or strict retry and error handling. Zoom's REST API provides that control. For this reason, the decision matrix in "APIs vs MCP Routing", a guide in the Zoom plugin in Anthropic's knowledge-work-plugins repository, routes all of those requirements to the `zoom-rest-api` skill.